A small team maintains an invoice-field extractor for a bookkeeping service and has one sprint to move it from Claude Haiku 4.5 to Claude Haiku 5.5. They read that the new model divides text into tokens differently, and they are unsure whether their request builder and response parser need rewriting for that reason.

The tokenizer alone requires no such rewrite. The shape of Claude API requests and responses does not depend on it. What shifts is anything measured or budgeted in tokens, since identical text comes out at approximately 30 percent more tokens on Claude Haiku 5.5, varying with content. The team should look at `max_tokens` values, cost estimates and any other token-based threshold in their code.

Separate changes in Claude Haiku 5.5 do affect parsing. Adaptive thinking is on by default, so a response can begin with `thinking` blocks, and the parser should select content blocks by their `type` field.